Four days, against an estimate of ten engineering weeks without AI assistance, was the time one engineering team needed to move 10,000 lines of code from Scala to Java. Performance improvements had been waiting on that manual work, and finishing it opened the way to them and to a newer version of the JDK (Java Development Kit). Anthropic's customer case study reports that the team worked at Stripe and used Claude models for the migration.